The `anthropic-workspace-id` header chooses the workspace for a Messages API request on Claude Platform when the credential covers more than one workspace. Other credentials work differently. A federation token whose federation rule covers more than one workspace gets its workspace from `workspace_id`, set in the federation token exchange. A Developer API key for one workspace is bound by the key's scope. Companies offering Enterprise Frontier Safeguards (EFS) must get this right, since a request through the wrong workspace can succeed without EFS.